# Reading a Claude Tag Slack channel with Terraform

The Anthropic Terraform provider, which is in public beta and may introduce breaking changes, includes a data source named `anthropic_beta_claude_tag_slack_channel`. It reads one Slack channel that has been set up for Claude Tag. By default it reports the settings that the channel stores, and with `include_inherited` it reports the settings that apply in the channel.

Four arguments can be supplied, and all of them are optional: `betas`, `find_one_by`, `id` and `include_inherited`. Five attributes come back as read-only values: `created_at`, `settings`, `slack`, `sources` and `updated_at`.

Two sets of identifiers describe the same channel. The `id` is the channel's identifier and begins with `slch_`. Slack's own identifiers for the channel are kept separately, in the read-only `slack` attribute. The `created_at` value is tied to `id`: it records when the channel was set up, by whichever route that happened, and it stays fixed for as long as `id` stays the same.

The data source always sends `experimental-claude-tag-2026-10-21` in the `anthropic-beta` header. Values listed in the data source's `betas` argument are sent in addition to that value and to the `betas` configured on the provider.

```hcl
variable "channel_id" {
  type = string # starts with slch_
}

data "anthropic_beta_claude_tag_slack_channel" "example" {
  id = var.channel_id
}

output "channel_created_at" {
  value = data.anthropic_beta_claude_tag_slack_channel.example.created_at
}
```